**`exec` and the `spawn-runner` hook's `EXIT` trap**

`exec` replaces the running shell, so an `EXIT` trap set in that shell does not run. This matters for a shell `spawn-runner` hook, which starts on-demand runners in Claude Code self-hosted environments (public beta on Team and Enterprise plans), when it uses this trap to turn failures into the retryable exit 1:

```bash
trap 'rc=$?; [ "$rc" -eq 0 ] || [ -n "${PERMANENT:-}" ] || exit 1' EXIT
```

In such a hook, do not start the last command with `exec`.